**Q: A teammate says the Organization API is still beta in the PHP SDK and that it has nothing for roles or plugins. True?**

That information is out of date. Version 0.53.0 of the Anthropic PHP SDK (2026-09-30) marked the Organization API endpoints as generally available. The same release added these to the Admin API:

- Claude Enterprise analytics
- spend limits
- RBAC (role-based access control) groups and roles
- per-user usage and cost reports, as part of analytics
- Plugins and Plugin Marketplaces

It also allowed removing a plugin's org-wide installation setting. If your project is pinned to 0.52.0 or earlier, upgrade to 0.53.0 or later to get these additions.